The advisor tool, which lets an executor model consult a second model, saw occasional use from Claude Sonnet 5.5 at `xhigh` effort in an Anthropic check on 20 SWE-bench Pro problems. With Claude Opus 5.5 as the advisor, Claude Sonnet 5.5 consulted on 3 of the 20 problems without the advisor tool's suggested system prompt for coding tasks. With that prompt, it consulted on 4 of the 20. Each consultation came on its attempts with the most turns.